`.handle_item()` is a method of `EnvironmentWorker`, the Anthropic SDK class that runs workers for self-hosted Claude Managed Agents environments. Depending on the SDK language, it is spelled `.handle_item()`, `.handleItem()` or `.HandleItem()`. It services one work item that has already been claimed, and it does no polling. Work items that are not sessions need no filtering by you: the method ignores and force-stops them itself.